**Honeybadger plugin for Claude: what can it create, and can it delete those things too?**

The Honeybadger plugin in the Claude marketplace, Honeybadger's official MCP server, lists eight creation tools, and each one has a matching delete tool. The creation tools are `create_alarm`, `create_check_in`, `create_dashboard`, `create_fault_comment`, `create_ingestion_key`, `create_integration`, `create_project` and `create_site`. Their counterparts are `delete_alarm`, `delete_check_in`, `delete_dashboard`, `delete_fault_comment`, `delete_ingestion_key`, `delete_integration`, `delete_project` and `delete_site`. So alarms, check-ins, dashboards, fault comments, ingestion keys, integrations, projects and sites can each be both created and removed through the listed tools, and every pair follows the same naming pattern, as with `create_site` and `delete_site`.